A catering group's file scanner reports a two-second processing time, so its developer plans to give uploads to Claude exactly 2,000ms before launch.

That leaves no room for the transfer. In Inference hooks, which let a Claude Enterprise organization's AI security server allow or deny files (beta), **File verdict timeout (ms)** covers the entire exchange, including sending the file frame that describes the upload. A verdict that arrives later counts as an unreachable server. The field accepts 1 to 10,000ms and defaults to 10,000ms.

It sits under **Check files** and can be edited while that switch is still off, so the value can be ready ahead of time. The developer picks a figure that includes sending time, then clicks **Save changes** or presses Enter. About a minute passes before every Anthropic server has it.